# Outcomes and grading in Deal Desk

In Deal Desk, the sample app for Anthropic's Claude Managed Agents workshop, a coordinator agent and its research sub-agents produce an investment thesis about fictitious companies, and that thesis is graded. The mechanism behind the grade is the outcome, a declaration of what done looks like for a session.

An outcome enters the session as an event. The chat input POSTs to `app/api/steer/[id]/route.ts`, and the handler written for TODO 3 turns the request body into a `user.define_outcome` event or an ordinary `user.message`, appending it with `client.beta.sessions.events.send()`. The two have separate roles, since it is the first `user.message` that takes the session from idle to running.

As the starter README describes it, the grader responds to a defined outcome by emitting `agent.outcome_evaluated` events. The Deal Desk interface renders these as the graded thesis. Outcome evaluations also reach the right rail, which polls `client.beta.sessions.retrieve(id)` and receives them together with the session's status, agent config and tools.

The workshop's outcome rubric sits among its shared assets, in `seed/outcomes/outcome-schema.json`. One of the README's stretch ideas is to tighten that rubric and watch the grader get pickier. Another concerns repetition over time: calling `client.beta.deployments.create()` with a cron schedule sets up a scheduled deployment that re-runs the agent on a cadence, which the README recommends for a daily portfolio re-evaluation.